A finance firm adopting Claude may need help configuring Model Context Protocol (MCP) servers, guidance on best practices for financial analysis workflows, and continuing support to manage and optimize its integrations. All three, together with an implementation program that runs six weeks and offers FSI-specific training, are included as the support and training in Claude for Financial Services, which are designed for financial professionals.